**Questions and answers about Descript's Underlord**

*What are Descript and Underlord?*
Descript makes video editing work like editing a document: a change to the text produces the matching change in the video. Underlord is Descript's AI agent. It is powered by Claude and takes on complex edits that users would otherwise perform manually.

*Is Underlord meant to produce a finished video by itself?*
No. Descript's stated philosophy is that Underlord should be a "co-editor to assist in creation, rather than a tool that can one-shot to a final result." The user stays in control, and the agent handles the tedious work.

*What does that collaboration look like?*
A user might ask, "Can you highlight parts of the script where an infographic might help me deliver my point?" The user then reviews the suggestions and pushes back on the ones they disagree with. Aleks Mistratov, Descript's Head of AI Product, said exchanges of this type were impossible with one-shotting and workflows and are far more possible with the agent.

*Do agent users end up editing less?*
Descript's numbers point the other way. Agent users made nearly 50% more edits per export than non-agent users and exported at an 8.6% (roughly 9%) higher rate. Anthropic's case study reads this as suggesting that Underlord is deepening the creative process, not replacing it.

*Who gains the most?*
Descript's team sees the most meaningful impact in expanding who can make videos in the first place. Rachel Bloch Mellon, Head of AI Engineering, allowed that a pro user turning out five videos a week might become much more efficient. She saw a bigger unlock for teachers with no time to learn complex NLE (non-linear editing) software and for small business owners who are short on time.